A shift supervisor in a machine shop prepares for the morning meeting and wants to know how many jobs are finished. Looking at the job list, she finds two different labels that both sound like an end state, and she cannot tell whether to count one of them or both.

Her shop uses Infor M3 as its ERP system, where production work orders are read with `PMS100MI_SearchMO` and `PMS100MI_Get`. The ERP connector file of the Claude for Manufacturing plugin tells skills to judge an M3 work order by the name in its `WorkOrderStatus` field. Two names count as closed: `OrderCompleted` and `OrderReady`. The supervisor's count of closed jobs therefore includes work orders with either label. This differs from M3 order lines and purchase orders, for which the file lists numeric codes such as `66` delivered and `75` put away.